To find out why a checkout service is slowing down, a user can type a plain question like "What's causing latency spikes in the checkout service?" and skip writing queries by hand. Four steps then happen automatically, as Anthropic describes them in its claude.com article on agentic coding: the relevant metrics are identified, suitable PromQL and LogQL queries are built, data is correlated across systems, and actionable insights are presented. Claude performs these steps inside Grafana's intelligent assistant for observability data.